One broad handler in the Claude Python SDK can take in API error responses, error events sent within a stream, client timeouts (the SDK stopped waiting), and connections that fail before any response arrives. That handler catches `APIError` from the `anthropic` package. Streaming code needs a second clause, because a connection that stalls or drops after the stream has begun falls outside `APIError`. The SDK's HTTP library, `httpx2`, supplies the class for that case: `httpx2.TransportError`.